Model Integrity is one of the quality standards for Task 2 (Financial Modeling) of the initiating-coverage skill in Anthropic's anthropics/financial-services repository. It has five requirements for the Excel model: all formulas link properly across sheets, projections contain no hardcoded numbers (except in the Assumptions tab), there are no circular references, the balance sheet balances for all years, and scenario switching works properly.